The session limit and the weekly limit are the two usage limits included in most paid Claude plans. The session limit resets every five hours, and the weekly limit resets once a week. Ultra is an exception: the Ultra plan has a weekly limit, but verified Ultra accounts don't have a five-hour limit. Max and Ultra plans carry one more limit, a separate weekly limit for Fable, which also resets once a week.